`capabilities.server_tools.code_execution` and `capabilities.code_execution` are two Models API fields with similar names and different meanings. The nested one, under `server_tools`, says whether a Claude model accepts the code execution tool. The top-level one says whether code can call the other tools in your request. Both are read from responses to `GET /v1/models` and `GET /v1/models/{model_id}`. The `server_tools` group was added on October 6, 2026.